# How to prepare SSH hosts for Claude Desktop v20.24353.0

Claude Desktop v20.24353.0 was released on 2027-01-05 with Claude Code 2.1.359 bundled. An SSH host here is a remote machine that Code sessions in Claude Desktop reach over SSH. The release changed what those hosts need, and part of the work had to happen before users' computers updated.

1. **Record the identifiers.** For administrators of SSH hosts, the release listed SSH helper version `b1ed95ffed62b0c8bc4407649cafdd5df48a5df8`. It also listed two SSH host launcher contracts: 1 for sessions and 2 for plugin commands.

2. **Add Claude Code 2.1.359 if you install it yourself.** The release raised the Claude Code version that SSH hosts need to 2.1.359, the same number as the bundled version. Administrators who install Claude Code on their hosts themselves had to add it before computers updated. Until it is there, sessions on those hosts might not start.

3. **Replace DSA keys.** The release removed DSA keys from the app's built-in SSH client.

4. **Check the key exchanges that each server offers.** The `diffie-hellman-*` key exchanges were removed from the built-in SSH client as well. On third-party deployments without the Enterprise Admin Console, the same exchanges were also removed from OpenSSH. For an old server, either update it or add `ecdh-sha2-nistp521` to `KexAlgorithms` in `sshd_config`.

5. **Let the computers update.** With version 2.1.359 in place, DSA keys replaced and old servers handled, the hosts meet the requirements that this release introduced.